**tres-wallets-upload: batches over 200 wallets**

The tres-wallets-upload skill in the TRES Finance plugin for Claude Code includes an existing-wallet check, an API call that finds wallets already present in Tres Finance. For large uploads the skill makes an exception. When a batch has more than 200 wallets, it tells Claude to skip the existing-wallet API check and to show the user an informational note.